**Diagnosing a 403 in Claude Code**

A developer signed in to Claude Code with a Claude account moves to a network that their Claude Enterprise organization hasn't listed. The result is an API error with status 403 and the text `Your IP address isn't in this organization's allowed range.` That message points to the organization's IP allowlist, the beta setting that lets covered apps be used only from specific IP ranges.